The prerequisites for Claude in Amazon Bedrock (the Messages API on the `bedrock-mantle` endpoint) are one required item and one optional item. The required item is an AWS account in which Amazon Bedrock model access is enabled for each Claude model you plan to call. The optional item is the AWS CLI, installed and configured, which is there for credential management.